An operations lead at a thirty-person furniture maker keeps hearing about a work management tool and wonders whether it suits only large corporations, and what it was originally for. The tool is monday.com, and its customers span a wide range. As of an August 20, 2026 claude.com article, more than 250,000 companies use monday.com to manage their work, from small and midsize businesses up to Fortune 500 organizations. The company had launched more than a decade before that article, and its core product back then was a visual interface that helped teams automate workflows and manage projects. Since then, monday.com has rearchitected the product from the ground up around collaboration between humans and AI agents, with Claude at the core.